A graduate student notices that the payment information on his Claude Pro subscription, which he bought on the web, is out of date. He assumes he has to cancel and sign up again to correct it.

Canceling is unnecessary, because billing details on an existing paid Claude subscription can be edited in place. He clicks his initials or name in the lower left corner, selects "Settings" from the menu, and goes to Settings > Billing. There he clicks the "Update" button next to his payment method, enters the new billing details in the payment update form, and clicks "Update" to save the changes.

The updated payment method is charged the next time the subscription renews. This procedure applies to Pro, Max, and Ultra subscriptions purchased on the web; app store subscribers manage their payment method through the Apple App Store or Google Play.